Rebalancing bikes across a city's docking stations is the job of a planning assistant built on Claude Managed Agents, a beta feature. Its developer guessed that the options for working with other agents were plain true/false flags and drafted `"subagents": true`.

The CreateAgent body uses objects here, not booleans. Its `multiagent` field has `type: "multiagent_20261001"` and three optional members: `workflows`, `subagents` and `advisor`. Each member is either `{"type": "enabled"}` or `{"type": "disabled"}`.

```json
"multiagent": {
  "type": "multiagent_20261001",
  "subagents": { "type": "enabled" },
  "workflows": { "type": "disabled" },
  "advisor": { "type": "disabled" }
}
```

Code that reads agents back, for example with `client.beta.agents.retrieve` in Python or TypeScript, shouldn't assume this type is always present. An existing agent can have the older `coordinator` type instead, so check `multiagent.type` before looking for the three members.